**Message Batches on Bedrock runtime? And can I pull usage reports with Anthropic's API there?**

No to both. Five Claude API endpoints are unavailable for Claude on Amazon Bedrock's `bedrock-runtime` endpoint: Message Batches, Models, Admin, Compliance, and Usage and Cost. A batch pipeline written against the Message Batches API, a script that lists models through the Models API, or a report fed by the Usage and Cost API can't be pointed at `bedrock-runtime`. The same goes for tooling built on the Admin or Compliance APIs. The Messages API is supported there.